**Q: I've got a vault set up in the Claude API beta. Where do I send requests to add and manage the credentials inside it?**

Credentials are nested under their vault, so each path includes the vault's ID as `{vault_id}`. Operations on a single credential also take its `{credential_id}`:

```http
POST   /v1/vaults/{vault_id}/credentials                           # Create a Credential
GET    /v1/vaults/{vault_id}/credentials                           # List Credentials
GET    /v1/vaults/{vault_id}/credentials/{credential_id}           # Retrieve a Credential
POST   /v1/vaults/{vault_id}/credentials/{credential_id}           # Update a Credential
DELETE /v1/vaults/{vault_id}/credentials/{credential_id}           # Delete a Credential
POST   /v1/vaults/{vault_id}/credentials/{credential_id}/archive   # Archive a Credential
```

On the collection path, `POST` creates a credential and `GET` lists them. Updating one is also a `POST`, sent to that credential's own path. Archiving adds `/archive` to that path and is a separate call from `DELETE`.